A lecturer preparing a seminar on US workplace AI wants to know whether older federal guidance on the topic still stands and whether White House policy can be quoted as settled. The AI Governance Currency Watch, a reference file in Anthropic's AI Governance plugin in the anthropics/claude-for-legal repository, addresses both in its US federal entries.

According to the file, the EEOC's 2023 AI guidance was still in effect as of May 2026, and readers should watch for a notice-and-comment rule. It also notes that executive orders change with administrations and says to verify current policy. The lecturer can present the 2023 guidance as in effect in May 2026, then check whether a rule has since appeared and which executive orders apply before the seminar.